`wolfram_alpha_query(query)` is the Python function that contacts Wolfram Alpha in the Claude Cookbook recipe on using the Wolfram Alpha LLM API as a Claude tool (April 3, 2024). It first URL-encodes the query with `urllib.parse.quote`. It then issues a GET request to the LLM API endpoint, passing the encoded text as `input` and the Wolfram Alpha App ID (`WOLFRAM_APP_ID`) as `appid`, with `timeout=30`.

```python
def wolfram_alpha_query(query):
    encoded_query = urllib.parse.quote(query)
    url = (
        f"https://www.wolframalpha.com/api/v1/llm-api?input={encoded_query}&appid={WOLFRAM_APP_ID}"
    )
    response = requests.get(url, timeout=30)
```